When a member asks for a higher spend limit and the request is approved automatically, the Claude API's beta Spend Limits API records an automatic raise on that member's per-user limit. Unless the limit is set to a different amount beforehand, Anthropic reverts it, and the revert comes some time after `expires_at`. The object that represents such a raise is `BetaSpendLimitAutoRaise`.